A platform team led by Wen has a folder of older Markdown shortcuts, including `.claude/commands/deploy.md`. Wen is now building an agent with the Claude Agent SDK and has blocked out a day to rewrite them all first.

That rewrite isn't required. These are custom command files, flat Markdown files whose filenames become command names, and they keep working. The file `deploy.md` creates `/deploy`, which behaves just as a skill saved at `.claude/skills/deploy/SKILL.md` would. In TypeScript, the prompt starts with the command name:

```typescript
import { query } from "@anthropic-ai/claude-agent-sdk";

for await (const message of query({
  prompt: "/deploy",
  options: { maxTurns: 10 }
})) {
  if (message.type === "result" && message.subtype === "success") {
    console.log(message.result);
  }
}
```

Skills, each a directory with a `SKILL.md` file, are the recommended successor to command files, so Wen's new work fits best in that form.